Priya Raman runs a small corporate advisory practice and has been asked by her partners to find an AI tool built for financial work rather than a general chat assistant. She wants to know what is out there for people who spend their days researching companies, checking deals, and producing client documents.

One option on the Claude Marketplace is Hebbia, a financial services AI platform labeled "Powered by Claude." Teams in banking, investing, and advisory use Hebbia for three things: research, diligence, and building the work they deliver. That matches the three activities Priya described. Hebbia's tagline on the listing reads, "Make every deal and investment decision with everything your firm knows." To pursue it, Priya can use the "Request to buy" option on Hebbia's Claude Marketplace page.